A hobbyist writing a Windows tool that sits in on his chess club's online meetings is tired of dragging DLL files into the output folder by hand after each build. The quick start in the Zoom plugin's Windows Meeting SDK skill (Anthropic's knowledge-work-plugins repository) handles this with a Visual Studio post-build event that copies the Zoom Meeting SDK's DLLs to the build output:

```cmd
xcopy /Y /D "$(SolutionDir)SDK\$(PlatformTarget)\bin\*.*" "$(OutDir)"
```

The source of the copy is the `bin` folder, where the skill's project layout keeps the DLL files and their dependencies under `SDK\x64` and `SDK\x86`. The destination is `$(OutDir)`. With the event in place, he opens the solution in Visual Studio, selects the x64 or x86 configuration, and presses F5 to build and run.